A company selling a data-analysis chatbot already keeps an eval, a scored set of test conversations for judging answer quality. Its product manager asks whether losing Claude's earlier reasoning mid-conversation really affects results or token use, and a developer is about to script the comparison herself.

The `claude-api` skill in Claude Code makes that comparison as part of a larger check:

```text
/claude-api preserved-thinking-migration
```

The subcommand finds, measures, and fixes code that edits conversation history. Such edits matter because preserved thinking on the Claude API keeps a `thinking` block valid only while the `system` prompt, `tools`, and preceding messages stay the same.

When the project contains an eval, the skill adds a further comparison. It sets the scores and token usage with dropped `thinking` blocks against those without. This extra result is conditional on the project having an eval.